**Q: Doesn't a wildcard certificate match any subdomain? I can't see why my `hr_search` route on a Claude Enterprise MCP tunnel fails the TLS handshake.**

A wildcard certificate doesn't cover an underscore. With that route name, Anthropic rejects the proxy's certificate, and the tunnel's proxy logs `tls handshake failed` for each request.

The fix has three steps, because the connector URL changes along with the route name:

1. Rename the route with hyphens, for example `hr-search`.
2. Apply the change to your install.
3. Add the connector with the new URL.

On a research preview tunnel, these instructions hold only for release 3.0.0 or later.